**Pre-release checklist for a Java service built on Claude Managed Agents**

Run through these items before shipping code that calls Claude Managed Agents (beta, under `client.beta()` in the Anthropic Java SDK). In this product an *agent* is the persistent configuration that sessions refer to, and an *environment* carries settings such as network access.

- [ ] **No agent creation on the hot path.** Search the code that serves requests for `agents().create`. It should find nothing. In production the create call belongs in setup, and the handlers should pass the saved agent ID to `client.beta().sessions().create`.

- [ ] **Definitions live in version control.** The recommended arrangement keeps agents and environments as files in the repository and syncs them with `ant apply`, a command of the Anthropic `ant` CLI. If Java code creates them instead, confirm that the project really must provision programmatically.

- [ ] **Network settings match the intent.** Where Java builds a cloud environment's configuration, the argument to `.networking(...)` decides access. This fragment selects limited networking while leaving package managers and MCP servers allowed:

```java
BetaCloudConfigParams.builder()
    .networking(BetaLimitedNetworkParams.builder()
        .allowPackageManagers(true)
        .allowMcpServers(true)
        .build())
    .build();
```

- [ ] **Every SDK name was verified.** Ask of each class, method, namespace and field whether someone confirmed it in the Java SDK repository or the docs. A name adapted from a cURL example or borrowed from a different language's SDK is a guess, and it should be checked before release.